The spec for a new insurance-claim explainer lists speed rules at the top: fastest model, one-line prompt, tight output cap. No prototype exists yet, so the developer has never seen how good an explanation of a denied windshield claim could be.

The recommended order on the Claude API puts those rules second. Step one is to engineer a prompt that works well with no constraints on the model or the prompt. Latency reduction strategies come afterward: choosing a faster model such as Claude Haiku 5.5, trimming prompt and output tokens, or streaming the response so users see it as it is generated.

The reason is that cutting latency prematurely might prevent the team from discovering what top performance looks like. After an unconstrained prompt produces strong explanations, the developer has a reference. Each speed change can then be compared with those results to see whether quality held up.